**Q: I've spent ages setting up MCP servers and project config for Claude Code on my workstation. If I continue a session from a browser through Remote Control, do I lose all of that?**

You keep it. Remote Control connects claude.ai/code or the Claude mobile app to a session that still runs on your workstation, so your whole local environment comes along: the filesystem, your MCP (Model Context Protocol) servers, your tools and your project configuration all remain available. When you work at claude.ai/code, you can also type `@` in a message and get autocomplete for file paths from the local project, even though the browser is on a different computer.